# Timeline of a weekday Sentry triage run

This sequence follows the Sentry triage quickstart in `anthropics/claude-quickstarts`, where a Claude Managed Agents deployment starts an agent session on a cron schedule and produces `TRIAGE_REPORT.md`.

**At creation.** The response to `deployments.create` contains `schedule.upcoming_runs_at`, and `deploy.py` prints it so that the firing times can be confirmed. According to the quickstart's `skill.md`, the deployment counts toward a ceiling of 1,000 per organization, and its schedule has per-minute granularity.

**9:00 AM Eastern, Monday to Friday.** With `0 9 * * 1-5` in `America/New_York`, the trigger follows the local clock regardless of DST. A schedule in the small hours needs more care: nonexistent times on spring-forward day are skipped, and doubled times on fall-back day fire twice. Staying outside 1-3 AM local, or using UTC, avoids both.

**Up to 10 seconds later.** The run may start this late.

**During the session.** The agent writes its report to `/mnt/session/outputs/`, a directory that the Files API captures automatically.

**1-3 seconds after the session goes idle.** Indexing can lag by this much. For that reason `run_now.py`, the script for manual runs, retries an empty file list a few times before giving up.

**When someone reads the report.** The setup checklist verifies five properties on the manual run's report:

- Searches were constrained to the selected org and project.
- Top issues are ranked by users affected.
- The status of Seer, the root-cause analysis tool, is explicit.
- Each top issue carries the label **Seer RCA** or **Model hypothesis**.
- No issue state, code or pull request was changed.